Two teams at a game studio want Claude to use the same private bug-tracker tools, which run as a Model Context Protocol (MCP) server inside the studio network. One team builds a triage agent in the Claude Console. The other sends direct requests from a build script. They wonder whether each needs a different product.

MCP tunnels on Claude Platform serve both. A tunnel links a workspace to private MCP servers, and on the Claude API two APIs support it: Claude Managed Agents and the Messages API. Each has research preview status, and each covers all models.

Once the tunnel has an active CA certificate and its stack is connected, the agent team selects it under **MCP servers** in the Console and supplies a **Subdomain** and **Path**. The script team passes the server's URL in the `mcp_servers` array, making the request in the workspace where the tunnel was created.